**Q: Once the merged agent is written, I assume I delete the two old subagents straight away so the router can't call them?**

Not yet. Step 2 of Anthropic's single-agent-loop-kit, which merges two subagents into one, says to keep the old pair's code and prompts in the repo, out of the router's sight, until the person running the migration says keep. The router, the component that dispatches work to subagents, is what changes now: it gets one entry instead of two, and the rules about calling one agent before the other are deleted. The variant you score, meaning the version of the system run against the eval, offers only the merged agent. Deletion of the old pair comes after the merge is kept.